The CMS Coverage Connector is listed in the Claude marketplace under the name "CMS Coverage," with the short description "Access the CMS Coverage Database." It gives Claude access to Medicare Part B coverage policies drawn from that database. Those policies include National Coverage Determinations, abbreviated NCDs, and Local Coverage Determinations, abbreviated LCDs. The marketplace page offers an "Add to Claude" link for the connector.